**Q: Claude.ai vs. Claude Code: what's the one difference that matters most?**

Claude Code works as an AI agent, and that is the key differentiator from Claude.ai. An AI agent is software that interacts with its environment and performs actions to complete a defined goal. For Claude Code, the environment is your development setup: your files, your terminal, and your codebase. With Claude.ai you move code back and forth by copying and pasting, while Claude Code acts on the project directly by reading code, editing files, and running commands.